The "Template Usage Notes" of the Brand Voice plugin's guideline template open with a rule about missing data: "Omit sections with no data rather than including empty placeholders". Brand Voice is Tribe AI's plugin for Claude Cowork, and the template is a raw markdown outline for generated brand voice guidelines, made of headings and bracketed placeholders such as `[term]` or `[date]`. Under this rule, a heading with nothing to fill it is removed from the finished guidelines.